Staged loading in Agent Skills spreads out the token cost of a Skill across three points in time. Startup brings in just the name and description of every Skill. The `SKILL.md` file, which holds a Skill's instructions, is read by Claude when that particular Skill becomes relevant. Any additional files wait longer still and are read only as needed. The result is that some of a Skill's tokens carry no immediate cost, although a loaded `SKILL.md` competes with the rest of the context.